**Certificate authority check in Claude Desktop v19.28495.1 (breaking change)**

Claude Desktop v19.28495.1 (2026-12-15) included a breaking change to certificate handling. Sessions began to refuse trusted root and intermediate certificates that aren't marked as a certificate authority, as well as those limited to another use. Where a proxy or gateway depends on such a certificate, every message fails, although Test connection still passes. The fix has an order: install a reissued certificate first, and then remove the old copy.